**Is there a mode in which Claude acts as the manager, breaking my project up and handing pieces out to other Claudes? I looked in Claude Code and nothing like that seems to be on.**

You're describing agent teams, and you haven't seen them because they are experimental and disabled by default in Claude Code. An agent team is a set of coordinated sessions run by a lead session. The team gets inter-agent messaging and a shared task list, which teammates share when they have the Task tools. Choose it when you want Claude to do the planning: divide a project into pieces, assign each piece, supervise the workers, and keep them in sync with one another.